**Which list of SSH hosts Claude Desktop uses**

Administrator-delivered configuration comes first when Claude Desktop decides which SSH hosts to allow. It may arrive from the Enterprise Admin Console, from a bootstrap server whose `bootstrapUrl` is set by device management or covered by `trustBootstrapDelivery`, or from machine-scoped management: `/etc/claude-desktop` on Linux, a configuration profile on macOS, `HKLM` policy on Windows. Next come the device's Claude Code managed settings. Last is whatever the user applied in the in-app configuration window, a category that includes `HKCU` user-scope registry policy. If none of these supplies `sshHostAllowlist`, SSH remote sessions stay off.